A chief data officer at a regional bank is asked by his board why the AI agents the company is trying out seem lost when they face internal data. He suspects that the agents lack the background his staff carry in their heads. DataHub's listing in the Claude marketplace addresses this gap. According to the listing, DataHub's MCP server gives AI agents the enterprise context they need to work with an organization's data, and DataHub calls it "the context layer that makes AI agents enterprise-ready." That phrase is DataHub's own description. The context it refers to includes curated knowledge such as business definitions, plus ownership, governance policies, quality signals, documentation and lineage. The officer can add the DataHub plugin to Claude from its listing on claude.com.